**Practice problems: arithmetic of the Claude button's dimensions**

These problems concern the web button for sign-in and Linked billing in Claude Platform OAuth, a prerelease Beta Service whose behavior can change and which might not suit production use. The relevant declarations are:

```css
.claude-button {
  gap: calc(10em / 14);
  min-height: calc(40em / 14);
  padding: calc(8em / 14) calc(12em / 14);
  border-radius: calc(8em / 14);
  font-size: 0.875rem;
}
.claude-button svg {
  width: calc(20em / 14);
  height: calc(20em / 14);
}
```

**Problem 1.** What does the number before `em` mean?

*Answer.* In `calc(Nem / 14)`, N is the size in pixels when the text is 14 pixels. The defaults can be read from the code: height 40, logo 20 by 20, gap 10, corner radius 8, and padding of 8 above and below and 12 at the sides.

**Problem 2.** Under what condition do those pixel values hold?

*Answer.* They hold at the default 14-pixel font size, on a page whose root font size is 16 pixels, because 0.875 × 16 = 14.

**Problem 3.** On such a page, which edit makes the text 17.5 pixels?

*Answer.* Set `font-size: 1.09375rem`. The full CSS also has `0.875rem` inside the shorthand `font: 500 0.875rem/1.4286 ...`, and that occurrence is left as it is. Only the `font-size` line is edited.

**Problem 4.** Give the resulting sizes.

*Answer.* The factor is 17.5 / 14 = 1.25. The minimum height becomes 50 pixels, the logo 25 by 25, the gap 12.5, the radius 10, and the padding 10 and 15.

**Problem 5.** What stays the same?

*Answer.* The 1-pixel border and the focus outline don't scale. The `:focus-visible` style remains a 2-pixel outline in the text color with a 2-pixel offset, plus a 2-pixel ring in the fill color.